Salesforce in Claude is a plugin with 37 prebuilt sales skills. It lets sellers and agents reason over the full revenue cycle, automate pipeline updates, and take governed action from within Claude. The plugin was what Claudeforce launched with, Claudeforce being the August 2026 deepening of the partnership between Salesforce and Anthropic.